`use_hosted_computer_tool` is the setting in Anthropic's computer-use-best-practices demo (anthropics/claude-quickstarts) that brings in the Claude API's computer-use safety classifiers, which run only when the Anthropic-defined computer tool is declared. It is enabled with `cfg.use_hosted_computer_tool = True` or with an environment variable. Only the `computer` tool's declaration changes. `computer_batch`, `browser`, `bash` and the rest stay explicit, and every tool still executes on the local machine.

```bash
CU_USE_HOSTED_COMPUTER_TOOL=true python -m computer_use "open TextEdit and type hello world"
```